**Our service is basically plumbing: customers send a prompt, we forward it to Claude and return the result. I figured the promptable question only applied to apps with a chat window.**

It applies to you as well. Claude Platform lists a model gateway, or resold API access, as a typical promptable offering. The label comes from what end customers can do and what they get back, and in a gateway they send their own prompts and receive Claude's responses, passed through. That matches your description: the customer writes the prompt, and Claude's response reaches them by way of your service. Classify a pass-through product of this kind as promptable.